Halfway through each task, an agent that tidies product catalogs for a garden-supply store runs a sandbox script asking Claude to categorize an item, then uses the answer in its next step. The script is on the team's list of calls to move, but a nightly batch job wouldn't help, since the agent needs the category right then.

In Claude Managed Agents (beta), a call from a `limited` cloud sandbox whose result the agent needs during the session should be made from a custom tool. The store's own application runs that tool, so the Claude API call happens outside the sandbox.

Two properties matter. The tool should be narrow, for example one that only categorizes a single item, and the application should check the tool's input before making the call. Swapping in a key from the session's organization is no substitute, because tool settings, approvals and budget wouldn't apply.